# The opening events of a Claude Code stream

Running `claude -p` (Claude Code's non-interactive mode) with `--output-format stream-json` produces one JSON object per line, and each object is an event:

```bash
claude -p "Explain recursion" --output-format stream-json --verbose --include-partial-messages
```

Near the top of that output is `system/init`, the event that describes the session. Its metadata includes the model, the tools, the MCP servers and the plugins that loaded.

## Why it is not always line one

`system/init` opens the stream only when no startup events come before it. Two kinds can:

- **Plugin installs.** With the `CLAUDE_CODE_SYNC_PLUGIN_INSTALL` environment variable set, Claude Code emits `system/plugin_install` events while marketplace plugins install ahead of the first turn. Each has `type` `"system"`, `subtype` `"plugin_install"`, a `uuid` and a `session_id`. A host program can turn them into a progress display.
- **Hooks.** While a configured `SessionStart` or `Setup` hook runs, the stream carries `hook_started`, `hook_progress` and `hook_response` events, delivered as the hook produces them.

A parser that treats the first line as the session metadata therefore breaks once either of these applies. It should read lines until it reaches `system/init`.

## Learning what this version supports

The init event may also hold `capabilities`, an array of strings. Each string names a protocol behavior that the running Claude Code version implements; `interrupt_receipt_v1` and `interrupt_cancel_queued_v1` are two examples. A program that depends on such a behavior should look for its name in this array instead of comparing version strings. The array is optional, so the program has to cope with its absence, and it should ignore any value it doesn't recognize.